Long tool inputs take time to write, and a user may prefer to watch one take shape than wait for the finished version. An application on the Claude API can show the input in progress for tools that the developer defines. It must be ready for the streamed input to be invalid JSON and deal with that before running the tool, and it should limit anything shown early to reversible actions. The capability is eager input streaming, known also as fine-grained tool streaming.